**Q: I think Claude's Zapier connector has its own tools for triggers and for looking at runs. Have I got that right?**

You have. A trigger is the event that starts an automation, and the Zapier connector's listing in the Claude marketplace shows four tools with "trigger" in the name:

```
search_triggers
get_trigger_fields
get_trigger_field_choices
get_trigger_run
```

Three more tools concern runs, the individual executions of a workflow:

```
list_workflow_runs
check_workflow_run
get_run_output
```

Note that `get_trigger_run` is a separate tool from `check_workflow_run` and `get_run_output`, even though all three names include "run." Together these make up seven entries in the connector's tool list.